A 1-page summary and a full analysis are written as separate files when research notes are summarized in the research-agent demo. The short version goes to `files/reports/executive_summary_[timestamp].txt`, while the complete analysis goes to `files/reports/detailed_findings_[timestamp].txt`. Claude creates this pair on the instruction of the `/summarize` slash command in Anthropic's GitHub repository anthropics/claude-agent-sdk-demos.